**Can I show a server tool call as "done" as soon as it appears?**

*My UI lists each tool call from the Claude API with a status badge. I mark web search complete whenever I see its block in the response.*

Check for the result block first. A `server_tool_use` block records a call to a server tool, one that Claude runs internally. If the response has no result block for it, that call is not complete yet. This can occur when the same response also contains a client `tool_use` block, which asks your code to run one of your own tools. The server tool's result block then arrives in a later response. Show the badge as pending until that block appears, and continue by sending only the client `tool_result` blocks with the same `tools` array.